**Does the Anthropic Java SDK pick up JVM proxy flags?**

*Our service launches with `-Dhttps.proxyHost` set. Will the Claude API client honor that, and how would I set a proxy in code if I wanted to?*

It will. By default, the Anthropic Java SDK client uses the JVM's proxy settings, and `-Dhttps.proxyHost` is one of them. To set a proxy from your code, pass the builder's `proxy()` method a `java.net.Proxy` object that holds the proxy's hostname and port:

```java
import com.anthropic.client.AnthropicClient;
import com.anthropic.client.okhttp.AnthropicOkHttpClient;
import java.net.InetSocketAddress;
import java.net.Proxy;

AnthropicClient client = AnthropicOkHttpClient.builder()
    .fromEnv()
    .proxy(new Proxy(Proxy.Type.HTTP, new InetSocketAddress("proxy.example.com", 8080)))
    .build();
```

Swap `proxy.example.com` and `8080` for your proxy's own hostname and port.